"If we find bad instructions in the helpdesk agent's memory, do we wipe everything?" asks the IT director of a hotel chain during a planning meeting. No one has decided.

Anthropic's Zero Trust for AI Agents guide says that when memory poisoning is detected, recovery depends on preparation. It recommends two mechanisms. Versioned memory stores allow rollback to known-good states. Quarantine procedures isolate suspected content for forensic analysis before it is deleted.

The guide adds two pieces of advance work: test rollback procedures before incidents occur, and define clear criteria for when a full memory purge is warranted versus targeted remediation. The director's question falls under that second task. The team should write down now which findings call for clearing all memory and which call for a narrower fix, then rehearse the rollback.